The TryPick methods of `RawMessageStreamEvent` number six in the Claude API C# SDK. `RawMessageStreamEvent` is the type of each item read from `client.Messages.CreateStreaming(parameters)`, and its methods are `TryPickStart`, `TryPickDelta`, `TryPickStop`, `TryPickContentBlockStart`, `TryPickContentBlockDelta` and `TryPickContentBlockStop`. Their names leave out the `Message`/`Raw` prefix, which is why the list contains `TryPickStop` and no `TryPickMessageStop`.